**Session history as the catch-up step after a reconnect**

The history of a Claude Managed Agents session is what a client reads to find events it did not receive live. For a session created with async tools, it is half of the recovery routine whenever the event stream drops or the server ends it. The other half is reconnecting, which the client repeats until the turn is over. The missed events can include tool calls that wait on the client, so opening a new stream without reading the history leaves the recovery incomplete.